Lena's team reaches Claude through its AWS account, and her shell holds AWS access keys and a session token instead of an Anthropic API key. She has to retire a saved agent job, and the bearer-token command a colleague sent her doesn't match those credentials.

On Claude Platform on AWS, archiving a Claude Managed Agents deployment (beta; a configured instance of an agent) uses a regional host and a request signed with AWS SigV4:

```bash
curl https://aws-external-anthropic.$AWS_REGION.api.aws/v1/deployments/$DEPLOYMENT_ID/archive \
    -X POST \
    -H 'anthropic-version: 2026-10-21' \
    -H 'anthropic-beta: managed-agents-2026-04-01' \
    --aws-sigv4 "aws:amz:$AWS_REGION:aws-external-anthropic" \
    --user "$AWS_ACCESS_KEY_ID:$AWS_SECRET_ACCESS_KEY" \
    -H "x-amz-security-token: $AWS_SESSION_TOKEN" \
    -H "anthropic-workspace-id: $ANTHROPIC_AWS_WORKSPACE_ID"
```

The region appears twice, in the hostname and in the signing string. Lena's key pair goes in `--user`, her session token in `x-amz-security-token`, and her workspace ID in the `anthropic-workspace-id` header.